Adding an artifact to a hillclimb eval report (claude-api skill, state schema v2) takes just a reference to it. With no type given, the type is inferred from that reference:

```json
{ "ref": "inputs/diagram.svg" }
```

To state the type explicitly, set `kind` to `"image"`, `"svg"`, `"html"`, `"pdf"`, `"json"`, `"text"`, `"code"`, `"file"` or `"url"`. An optional `alt` string can accompany it. This object, with the shape `{ kind?, ref, alt? }`, is the schema's `Attachment` type.